**Worked example: one change travels around the AI-native loop**

This example follows a single product change through the software development lifecycle as Anthropic's AI-native SDLC playbook (August 21, 2026) lays it out. Suppose users of a web application complain that search is slow.

At the Plan stage, Claude synthesizes those pain points directly from their sources and records them in intent.md, which a person can read and a machine can act on. The markdown format is deliberate. The playbook makes .md files the predominant artifact of the early stages because a product owner and an agent can both read and act on the same file.

Acceptance of intent.md triggers the requirements and design pass. Rather than analysts writing a spec that designers then parse, the team handles requirements and design for the search fix in one working session with an agent. Standards encoded as skills and versioned in git guide that session.

Approval of spec.md triggers plan mode. From the Build stage onward the kind of artifact changes: it is now code and its records rather than mainly markdown. When the PR for the search fix is merged, the merge triggers the pipeline.

After release, the Maintain stage takes over. Humans traditionally watched production for bugs, but in the playbook's model agents monitor the live deployment. If a control band is breached in production, the breach is diagnosed and written back as a new intent.md. That file starts the next pass, so the change ends where it began, at the Plan stage, with each commit along the way having initiated the stage after it.